Anthropic's 3-statement-model skill, in the model-builder plugin of the anthropics/financial-services repository, tells Claude to look for visual cues that separate input cells from formula cells in a financial model template. The cues are font color and cell shading. The skill gives the common color conventions as blue font for inputs, black font for formulas, and green font for links to other sheets. This check is part of Step 1, done before any data is entered.